**Q: I came across something called Supermetrics Marketing Analytics while browsing Claude add-ons. What is it for?**

Supermetrics Marketing Analytics is a plugin listed in the Claude marketplace, and you add it to Claude from its listing page with the "Add to Claude" button. Its stated purpose is to analyze and manage ad campaigns and social media. The analytics areas it names are PPC (pay-per-click advertising), SEO (search engine optimization), ecommerce and social media. The short description mentions Google Ads, Meta Ads, Facebook Ads, TikTok Ads, LinkedIn Ads, Instagram, Google Analytics and Search Console, followed by "& more".